`composer require` is the Composer command to use when upgrading Anthropic's PHP SDK for Claude API version `2026-10-21`:

```bash
composer require "anthropic-ai/sdk"
```

It upgrades the `anthropic-ai/sdk` package to version 1.0.0, the first PHP release to use that API version. Running `composer update` alone is not a substitute, because it stays within the version constraint that the project currently has. Release the upgrade together with the fixes for the API's breaking changes. Amazon Bedrock calls to models numbered 4.6 or lower keep their present SDK version.